**Resume-cost fields in Claude Code `SessionStart` input**

`seconds_since_last_response`, `context_tokens`, `prompt_cache_likely_expired`, and `estimated_cache_write_usd` are four extra input fields for Claude Code `SessionStart` hooks. They require Claude Code v2.1.251 or later and arrive only when `source` is `"resume"` or `"fork"` and the transcript holds at least one response from Claude. With them, a hook can report the cost of resuming a stale conversation before the first request, for example through a `systemMessage`.

```json
{
  "source": "resume",
  "seconds_since_last_response": 5400,
  "context_tokens": 182340,
  "prompt_cache_likely_expired": true,
  "estimated_cache_write_usd": 1.1396
}
```